**Q: At startup Claude Code tells me to rename `.claude/skills/anthropic-skills`, and the line ends with "· 2 more". Where do I see the other two, and what do I change?**

The debug log names each refused item; the startup notice describes only the first and counts the others:

```text
Not loaded: rename .claude/skills/anthropic-skills, then restart — its name uses "anthropic-skills", a name reserved for the skills synced from your claude.ai account
```

Claude Code keeps that log only in debug mode, so start it with `claude --debug-file <path>` and open the file at that path.

Each item uses the reserved name `anthropic-skills` or a name starting with `anthropic-skills:`. Depending on the item, rename the folder, file or workflow, or edit the `name:` line in its frontmatter. Then restart the session.